An immigration clinic director has a few minutes between student meetings and wants the tools usable today, without hunting for documents.

The quick path of the `cold-start-interview` skill, the setup step in Anthropic's legal-clinic plugin (claude-for-legal repository on GitHub), suits her. It is offered as a 2-minute setup and asks only for the basics: practice area or areas, jurisdiction and supervision style. She starts it with the command below and picks quick at the preamble.

```
/legal-clinic:cold-start-interview
```

For client-letter format, IRAC scaffolding and deadline cadence, she gets working defaults. The skill tells Claude to write the configuration with a `[DEFAULT]` marker on everything beyond the basics. Its closing message says she can start using the commands right away, and that output which feels off usually traces to a default worth tuning, which the skill concerned will identify.